**Who has to check eligibility before relying on Legacy ZDR**

Requests that use Enterprise Frontier Safeguards (EFS) and apps that use App Attest are outside one set of Claude API rules: those that decide whether an existing legacy zero data retention (Legacy ZDR) arrangement extends to Anthropic's Claude Opus 5.6. Other Legacy ZDR organizations need to check their status first, since some qualify and some don't. Having the arrangement in place is not automatic permission to run Claude Opus 5.6 under it.